**Self-check quiz: support and availability of thinking on Claude Platform**

Thinking is the feature that lets Claude reason through a problem before it gives an answer. Try each question before reading its answer.

**1. Which field of a Managed Agents agent definition turns thinking off?**
None does. An agent definition has no `thinking` field. In Managed Agents thinking is always on, and the product sets the configuration itself.

**2. A team deploys on Microsoft Foundry. Is thinking a beta feature there?**
No, it is stable. The same status holds on the Claude API, Amazon Bedrock (bedrock-runtime included), Claude Platform on AWS, and Claude Models on Google Cloud in both the Anthropic managed and Google managed forms.

**3. True or false: thinking is eligible for zero data retention (ZDR) with no exceptions.**
False. Thinking is ZDR eligible, but Covered Models are subject to restrictions.

**4. Name the supported models with a version 4 model ID.**
They are `claude-opus-4-8`, `claude-opus-4-7`, `claude-opus-4-6`, `claude-sonnet-4-6`, `claude-opus-4-5-20251101` and `claude-haiku-4-5-20251001`.

**5. Which version 5 Opus, Sonnet and Haiku models support thinking?**
For Opus, `claude-opus-5-6`, `claude-opus-5-5` and `claude-opus-5`. For Sonnet, `claude-sonnet-5-6`, `claude-sonnet-5-5` and `claude-sonnet-5`. For Haiku, `claude-haiku-5-5`.

**6. Do the Fable and Mythos models support thinking?**
Yes. The supported Fable IDs are `claude-fable-5-2`, `claude-fable-5-1` and `claude-fable-5`. The supported Mythos IDs are `claude-mythos-5-2`, `claude-mythos-5-1`, `claude-mythos-5` and `claude-mythos-preview`.